A freelance developer wants Claude to work through a long refactor while she commutes home. Her habit has been to leave the laptop open on the passenger seat with Claude Desktop running, and she assumes that running the job elsewhere would add a server bill.

A cloud session in Claude Desktop's Code tab fits this. Cloud sessions run on Anthropic-managed infrastructure by default, and they continue in the background even if you close the app. Their usage counts toward your subscription plan limits, with no separate compute charges, so a long refactor draws on her plan's limits.

Before sending her first message, she opens the environment selector, which sets where Claude runs, and picks a cloud environment. A cloud session works from repositories, so she selects the repository to refactor, describes the task, and closes the app.